Getting a new capability into a breakout of Anthropic's agent-sdk-workshop means editing two Python files. In the breakout's `config.py`, the tool's category has to appear in `TOOL_CATEGORIES`. Before that, the tool must exist and be registered: it is written as an `async def` function under the Agent SDK's `@tool` decorator, placed in the `tools` list of a `create_sdk_mcp_server()` call, and named in the `TOOL_CATALOG` dict. Opening the file, writing the function, registering it and enabling its category are the four steps for extending the shared library, `tool_library.py`.